**Setting a `--plugin-dir` plugin to `false` in `enabledPlugins`**

`enabledPlugins` is the Claude Code setting that says which plugins should be on, and it also applies to session-only plugins passed with `--plugin-dir`. Setting such a plugin's id to `false` in any settings file turns it off. That stops it from shadowing, meaning replacing, a same-named plugin, and it works when a parent process passes the flag for you. For a manifest name of `hello-plugin`:

```json
"enabledPlugins": {"hello-plugin@inline": false}
```